An application that needs Claude to produce an Excel workbook, a Word report or a PowerPoint deck through the Claude API does not have to author a Skill for those formats, and the same goes for PDF work. Anthropic's pre-built Agent Skills cover all four. With the code execution tool included, the developer refers to the matching Skill in `container.skills` by its `skill_id`: `xlsx`, `docx`, `pptx` or `pdf`.